A choir director's assistant app has Claude download public-domain scores. The downloads finish, but the state report, the browser status that the SDK reports after calls, never says where a score was saved. The TypeScript developer suspects a driver bug.

This is how the file policy behaves in the browser toolset, a beta feature of the Claude Platform Python and TypeScript SDKs. The shipped policy takes three options:

```typescript
import { BetaNodeFilePolicy } from "@anthropic-ai/sdk/helpers/beta/toolsets/node";

const filePolicy = new BetaNodeFilePolicy({
  uploadRoots: ["/task/uploads"],
  downloadDir: "/task/downloads",
  exposeDownloadPaths: false
});
```

Python's `BetaLocalFilePolicy` names them `upload_roots`, `download_dir` and `expose_download_paths`. The first is a list of paths. A download's `path` is included only when two conditions hold together: `exposeDownloadPaths` is true, and the file sits inside the download directory. With the option false, as above, the path is left out.